# Design note: accountability in SEP-2149

**Subject.** SEP-2149, created 2025-01-15, defines governance rules and a charter template for the Working Groups and Interest Groups of the Model Context Protocol (MCP) community. A charter records a group's mission, scope, leadership and work. The SEP is Final and stands as a historical record of the accepted design.

**Origin of the template.** Kubernetes governance structures served as the model. The authors adapted them for the charter template and shaped the result around MCP's own needs, which community interviews had brought out. One reported problem was unclear authority: Working Groups did not always know what they could decide alone and what needed Core Maintainer approval.

**How default decisions stay accountable.** The default method is lazy consensus, which is built on an announcement and a deadline. According to the SEP's rationale, that structure documents decisions, so the method itself produces the record. The rationale also keeps blocking rights in place for substantive concerns, so an efficient default does not remove the ability to object.

**Security position.** SEP-2149 is a Process SEP and states that it has no direct security implications. It claims only an indirect benefit: clear delegation of authority and clear decision processes support security by ensuring that decisions are made at appropriate levels and with proper accountability. The example authority table in the charter template shows what such levels look like for a Working Group. Meeting logistics rest with the Leads, while a breaking or fundamental spec change needs group consensus, then Core Maintainer approval and wider review. Interest Groups make no binding decisions and are exempt from that table.